Marco wants Claude Code to pay special attention to accessibility when his script asks it to review components. A colleague suggested swapping in a whole new system prompt, but Marco likes how Claude Code already behaves and only wants an extra instruction.

The `--append-system-prompt` flag is the right one for him. It adds instructions while keeping Claude Code's default behavior:

```bash
claude -p "Review the components folder" \
  --append-system-prompt "Focus on accessibility problems."
```

The colleague's idea corresponds to `--system-prompt`, which fully replaces the default prompt. Replacing it has a side effect: the run also starts without the git status snapshot. Marco would choose `--system-prompt` only if he wanted to write the entire prompt himself and could accept starting without that snapshot.